Before drawing the message box in her webinar tool, product engineer Hana wants to know what an attendee is allowed to do right now: write to anyone, write only to the whole room, or not write at all.

In the Zoom Video SDK for Web, `chatClient.getPrivilege()` answers that question. It returns a `ChatPrivilege` value, imported from `@zoom/videosdk`. The Zoom plugin for Claude shows three cases:

```javascript
import { ChatPrivilege } from '@zoom/videosdk';

const privilege = chatClient.getPrivilege();

switch (privilege) {
  case ChatPrivilege.All:
    // Can chat to everyone and privately
    break;
  case ChatPrivilege.NoOne:
    // Cannot send chat
    break;
  case ChatPrivilege.EveryonePublicly:
    // Can only send to everyone (no private)
    break;
}
```

`All` permits both group and private messages, so Hana shows the recipient picker. `EveryonePublicly` rules out private messages, so she hides it. `NoOne` means chat cannot be sent.